# Annotated example: generating code scaffolds with extended output

Suppose a team wants Claude Opus 5.5 to produce a large code scaffold for each of two services. Scaffolds are one of the long single-turn outputs that extended output (beta) is built for, along with book-length drafts, technical documentation, exhaustive data extraction and long reasoning chains. The Python SDK call looks like this:

```python
import anthropic
from anthropic.types.beta.message_create_params import MessageCreateParamsNonStreaming
from anthropic.types.beta.messages.batch_create_params import Request

client = anthropic.Anthropic()

message_batch = client.beta.messages.batches.create(
    betas=["output-300k-2026-03-24"],
    requests=[
        Request(
            custom_id=f"scaffold-{service}",
            params=MessageCreateParamsNonStreaming(
                model="claude-opus-5-5",
                max_tokens=300_000,
                messages=[
                    {
                        "role": "user",
                        "content": f"Write a complete project scaffold for a {service} service.",
                    }
                ],
            ),
        )
        for service in ["inventory", "shipping"]
    ],
)
```

**The beta path.** The call goes through `client.beta.messages.batches.create`, and both types are imported from modules under `anthropic.types.beta`.

**The header.** The `betas` list carries `output-300k-2026-03-24`, which moves the `max_tokens` cap from 128,000 up to 300,000. It has this effect only on the Message Batches API. Developers porting the example write `maxTokens` in Java or PHP and `MaxTokens` in C# or Go.

**The model.** It must have a batches ceiling in the output limits table. Swapping in Claude Opus 5.6 or Claude Sonnet 5.6 makes any request above 128,000 output tokens fail despite the header, possibly with no visible error until the batch ends.

**The identifiers.** `custom_id` is the label you attach to a request, and no two requests in a batch may share one. Results are not guaranteed to come back in submission order, so the shipping scaffold could appear first. Descriptive values such as `scaffold-inventory` let you pair each result with its request.